Wedding planners juggle venues, caterers and dates, and one developer's planning app does the same with tools. If the venue check says that Saturday is booked, the app should rethink the caterer query rather than carry on with its original plan. The app is deployed on Microsoft Foundry (hosted on Azure), and the developer has to pick a model.

The matching feature is interleaved thinking, which is thinking that happens between tool calls. On Microsoft Foundry (hosted on Azure), seven models have it available through the Messages API: Claude Opus 5.5, Claude Opus 5, Claude Opus 4.8, Claude Sonnet 5.6, Claude Sonnet 5.5, Claude Sonnet 5 and Claude Haiku 5.5.

On these models it is part of adaptive thinking and on by default, so no beta header is required. Claude Haiku 4.5 is in beta on this hosting and interleaves only with the deprecated extended thinking and the beta.